**Q: I shortened `$exportFormat` to `$ef` in my TRES query and no report ever appeared. Why would a variable name matter?**

In TRES Finance exports, the name is how the parameter gets found. The `tres-report-create` skill in the TRES Finance plugin for Claude Code explains that the BFF, the backend handling the GraphQL queries, reads export parameters from `info.variable_values` by name. They must be passed as variables named exactly `exportName`, `exportFormat` and so on. Renamed variables such as `$ef`, and inline literals, silently create no report. The skill's working Transaction Ledger query declares them like this:

```graphql
query($limit: Int, $offset: Int, $timestamp_Gte: DateTime, $timestamp_Lte: DateTime,
      $exportFormat: String, $exportName: String, $currency: String, $outputFormat: ReportOutputFormat) {
  transaction(limit: $limit, offset: $offset, timestamp_Gte: $timestamp_Gte,
              timestamp_Lte: $timestamp_Lte, exportFormat: $exportFormat,
              exportName: $exportName, currency: $currency, outputFormat: $outputFormat) {
    results { id }
    totalCount
  }
}
```